**Got token counts per Claude model already. Now finance wants actual money. Is there a matching report?**

Yes, the cost endpoint of the Usage and Cost Analytics API. Query it over the same date range as your usage read so that tokens and dollars line up, and group by model, cost type and token type:

```
GET /v1/organizations/analytics/cost
  ?group_by[]=model
  &group_by[]=cost_type
  &group_by[]=token_type
  &starting_at=<same start as the usage read>
  &ending_at=<same end as the usage read>
```

Sum the `amount` field across the rows. That field is in cents, so divide the sum by 100 before handing it to finance as dollars. On a seat-based Claude Enterprise plan, the figures reflect usage credits only.